Manual effort used to limit how many tailored analyses and client-ready materials Thomson Reuters' survey-insight teams could produce for different audiences. CTO Joel Hron said that work can now be parallelized and done far more efficiently, at a scale once hard to justify. He compared it to shifts the company was beginning to see in its engineering processes with Claude Code, and credited Anthropic's Cowork, which he said has the potential to change other parts of the business similarly.